Chris Mansi, MD, CEO and co-founder of Viz.ai, is quoted on Anthropic's healthcare solutions page on the subject of commercial pharma. He said: "Anthropic's models are unmatched in their reasoning capabilities and safety design." He also said the collaboration between the companies "accelerates our shared mission to ensure that clinical-grade agentic AI becomes a trusted, transformative force across global pharma."